**Listing saved instructions across a Claude Enterprise organization**

Two text fields hold a member's saved instructions: **Global instructions** in Cowork and **Instructions for Claude** in claude.ai. A Claude Enterprise organization has been able to read both for each member since October 15, 2026, as a beta capability of the Compliance API. No new kind of key is involved, since the existing Compliance Access Key works, provided the `read:compliance_user_data` scope is present. Some members have appeared to have no instructions since January 5, 2027 because theirs are withheld. The request is:

```
GET /v1/compliance/organizations/{org_uuid}/user_preferences
```